**`lyft_10k`: a tool the ReAct agent selects by itself**

`lyft_10k` is one of two QueryEngine tools in the Claude Cookbook LlamaIndex ReAct agent tutorial (March 2, 2024, Python). It retrieves from Lyft's 2021 10-K filing, while `uber_10k` covers Uber's. The agent, configured with Claude Opus 5.5, has both tools and decides which one fits a question. For the query below, the tutorial's run shows a single call to `lyft_10k` and none to `uber_10k`. The agent then judged that it had enough information and gave its answer with no further tool use.

```python
response = agent.chat("What was Lyft's revenue growth in 2021?")
```